**Why `bid-comparability.md` asks for a format up front**

The bid-comparability reference of the supplier-quote-request skill, part of the Claude for Manufacturing plugin, argues that fixing the response format before bids arrive is what makes the later comparison honest. Without it, suppliers answer in different shapes: per piece or per lot, tooling included, quoted separately or amortized, and on differing freight terms. The buyer then normalises the bids after the fact, guesses at whatever was left unstated, and compares something that is partly the buyer's own reconstruction instead of what suppliers offered.